After a support agent walks a customer through an online application on a shared screen, the marketing manager would like that event to appear in the customer's contact history. For teams on HubSpot, the Zoom plugin's Form Completion Assistant use case (in anthropics/knowledge-work-plugins) gives an example. It records the co-browsing session, in which an agent guides the customer through the form with the Zoom Cobrowse SDK, as an activity on the contact:

```javascript
await hubspot.contacts.createActivity(contactId, {
  type: "cobrowse_assistance",
  timestamp: Date.now(),
  properties: {
    form_type: "loan_application",
    duration: sessionDuration,
    completed: formCompleted
  }
});
```

The activity type is `"cobrowse_assistance"`, and `Date.now()` supplies the timestamp. Three properties describe the session: `form_type` names the form, `duration` records how long the help lasted, and `completed` records whether the customer finished the form.